**Q: OK, I've written two tool classes in Ruby and they're just sitting there. How do I turn them into an actual MCP server?**

Create the server object with `MCP::Server.new` from the Model Context Protocol (MCP) Ruby SDK. It takes a name, a version, the tool classes and the capabilities. For a weather server whose tools are the `MCP::Tool` subclasses `GetAlerts` and `GetForecast`, it looks like this:

```ruby
server = MCP::Server.new(
  name: "weather",
  version: "1.0.0",
  tools: [GetAlerts, GetForecast],
  capabilities: { tools: {} }
)
```

Note that `tools` lists the classes themselves. The `capabilities` argument tells clients what the server offers, and here that is only tools. To start serving over stdio (standard input and output), pass `server` to `MCP::Server::Transports::StdioTransport.new` and call `open` on the resulting transport.